"Extend your team" is one group of skills in Anthropic's Claude for Nonprofits plugin, and it covers three areas. For marketing, Claude plans campaigns sized to team bandwidth, drafts in the organization's voice, and gives content a second read. For hiring and people, it builds job posts with an interview guide and scoring rubric, plans a new hire's first 90 days, and answers staff questions from the handbook. For board and leadership, it identifies skills the board is missing, drafts candidate outreach, prepares orientation packets, and plans meeting decks.